**Is one `extraEnv` entry enough for the proxy in the MCP tunnel Helm chart? Also, can I embed `user:password@` in it?**

One entry isn't enough, and credentials don't belong there. For a Claude Enterprise MCP tunnel, the setup component and the tunnel client each get the forward proxy's address in `values.yaml`:

```yaml
setup:
  extraEnv:
    - {name: HTTPS_PROXY, value: "http://proxy.example.corp:3128"}
tunnel:
  client:
    extraEnv:
      - {name: HTTPS_PROXY, value: "http://proxy.example.corp:3128"}
```

If your file already has a key such as `tunnel`, merge these values under it.

The pod spec and the Helm history both store the address, so any password inside it would be stored too. When the proxy normally asks for credentials, the preferred fix is a proxy rule that lets the stack through without them.